For a daily token count on a device connected to the Claude desktop app, the field to read is `tokens_today`, which holds output tokens since local midnight, resets at that time, and is persisted so that a restart does not clear it. A running total since the desktop app was started is held in `tokens` instead. In the documented example the values are `"tokens": 184502` and `"tokens_today": 31200`. Both counters are part of the Hardware Buddy BLE Protocol's heartbeat snapshot.